**Q: `egress-check.sh` prints "Install ping" and quits. What's missing?**

Your runner image has no `ping`. The egress check script for the self-hosted Agent Proxy (public beta), which tests the egress rule on self-hosted Claude Code runners, needs five programs: `curl`, `getent`, `openssl`, `ping`, and `timeout`. It looks for them before any check runs and exits with status 2 if one is absent:

```bash
for c in curl getent openssl ping timeout; do command -v "$c" >/dev/null || { echo "Install $c" >&2; exit 2; }; done
```

Add the `iputils-ping` package to the image. The example runner image is one that lacks `ping`, so it needs this package too.